**Are cloud-run Cowork sessions included in connector calls?**

*New here. I learned that Cowork doesn't always run on the person's own computer. Does `connectors_used_count` in the Claude Enterprise Analytics API see those sessions?*

It depends on the date. Some Cowork sessions run in the cloud, in Anthropic-managed environments, instead of on the user's machine. In user activity, `connectors_used_count` counts the successful connector calls from those sessions, in both `cowork_metrics` and `chat_cowork_unified_metrics.sessions`.

Two gaps apply. For dates before November 9, 2026, most of those calls are left out, and the earlier dates are not restated, so don't compare totals across that date. Separately, the count for the most recent available day can be low until the next day's data arrives.